When a diner sits down, a restaurant's table assistant should gain an ordering tool and lose its waitlist tool. With the Claude API beta `inline-tools-2026-09-15`, both changes are made with blocks in an appended `role: "system"` message while `tools` stays as first sent.

A `tool_addition` block introduces a tool. Its `tool` field has the type `tool_definition`, and the complete `tools` entry (name, description and `input_schema`) sits inside `definition`:

```json
{
  "role": "system",
  "content": [
    {
      "type": "tool_addition",
      "tool": {
        "type": "tool_definition",
        "definition": {
          "name": "place_order",
          "description": "Send dishes to the kitchen for a table.",
          "input_schema": {
            "type": "object",
            "properties": {"dishes": {"type": "array", "items": {"type": "string"}}}
          }
        }
      }
    }
  ]
}
```

A `tool_removal` block does the opposite job. It withdraws a tool by reference, so the waitlist tool is pointed at and its definition is not repeated.